A team building a Claude feature that summarizes meeting notes might ask whether it is ready to refine its prompt. It is ready if it can answer three questions. Has it clearly defined what success means for this use case? Can it test results empirically against that definition? Does it have a draft prompt to work on? Defined success criteria, empirical tests and a first draft are the three prerequisites that Anthropic assumes for prompt engineering with Claude.